**Q: We want to add our own tools to `MerchantAgent` from `commerce-agents`, and our portal has its own routes for viewing and removing memories. What are the hooks?**

For extensions, `merchant_agent_runtime` provides `extra_presentation_tools` and `extra_delegates`, which append a deployment's own presentation tools and delegates. For memory, `agent.memory` is the agent's `MemoryRuntime`. A portal that has its own memory routes does its reads and deletes through `agent.memory.store`, where `agent` is the `MerchantAgent` instance that the host application constructed.